Kenji, a freelancer building a booking site for a music teacher, found two placeholders in the join code for embedded lessons and did not know what belonged in them:

```javascript
sdkKey: 'YOUR_SDK_KEY',
signature: 'YOUR_SIGNATURE',  // Generate server-side!
```

These are fields of `ZoomMtg.join` in the Zoom Meeting SDK. The Zoom plugin's `build-zoom-meeting-sdk-app` skill explains both. The SDK Key and SDK Secret are a pair of credentials that come from the Zoom Marketplace. The signature is a different thing: a JWT, a signed token, and it is signed with the SDK Secret.

Kenji therefore takes the key and secret from the Marketplace and produces the signature himself. The skill warns, "Never expose SDK Secret in client code," so signing happens on a server. Its Node.js example signs with `HS256` using `process.env.ZOOM_SDK_SECRET` and returns the signature and key to the browser.